**Must an earlier-dated tool version be replaced before using Skills?**

A developer reading Agent Skills examples sees `code_execution_20260521` and wonders whether a project on another version has to migrate. It does not, provided that its version is a current one. Skills need code execution enabled in the Messages API request, and every current version of the tool fulfills that. The one thing to get right is the tool `type`, which should be the value listed on the code execution tool page. One such alternative, shown as a Python SDK argument, is `code_execution_20250825`:

```python
tools=[{"type": "code_execution_20250825", "name": "code_execution"}]
```